# A record is not a bucket: what deleting External Storage removes

Enterprise Frontier Safeguards (EFS), which is in beta, offers customer-owned storage: a workspace's Sealed Safety Data is kept in a bucket in your own cloud account. On Google Cloud Storage, two separate things exist once setup begins. One is the bucket, with its key, roles, and grants, which a Terraform file creates in your project. The other is Anthropic's record of that bucket, called an External Storage in the Admin API and a storage destination in the Claude Console.

Deletion acts on the record alone. Whether you use the API or the Console's **Delete** action, the bucket and Anthropic's grants remain in your project afterward.

The record can be deleted only if no workspace has ever used it. Such a record has the status `pending_configuration` or `available`, and Anthropic deletes it at once. The Console equivalent is a destination showing **Needs setup** or **Ready**, removed through its row menu under **Storage destinations**. After first use, the status stays `active` or `draining` even when the last workspace detaches. A delete then fails with `external_storage_in_use` in `error.details.error_code`, and the next step is your Anthropic account team.

Two setup failures depend on this distinction. When the bucket's name is already taken, you delete the record and repeat the bucket setup with a new name in a new empty folder; the key and roles from the first apply stay in your project. When **Test setup** or the activate request reports that another organization has used the bucket, the remedy is identical, and the first apply's bucket, key, and roles all stay where they are.